Turning thinking off is allowed on Claude Haiku 5.5 when effort is `high` or lower, using this setting:

```json
{"thinking": {"type": "disabled"}}
```

The cost is that the request cannot ask the Claude API to drop thinking blocks invalidated by a history edit, the behavior called `drop_block`. An attempt to get it returns a 400, because the field involved, `block_binding`, is accepted by Claude Haiku 5.5 only alongside `thinking: {"type": "adaptive"}`.